**A 400 from a Claude Managed Agents session at its budget listed four event types. Why those four?**

They are the settle events, which resolve work already in progress instead of starting new work: `user.tool_confirmation`, `user.tool_result`, `user.custom_tool_result` and `user.interrupt`. A session at its spend cap accepts only these. Anything that would start new work, `user.message` for example, gets a 400 naming that list.

One of the four behaves unusually. If all threads are paused at the cap, a `user.interrupt` is accepted and ignored: it changes nothing and never shows up in the event list. None of these events resumes the session. Only changing or removing the budget does that.